Anthropic-managed storage and Enterprise Frontier Safeguards (EFS, in beta) don't go together: a workspace using it isn't on EFS, because Anthropic stores encrypted copies of that workspace's prompts and responses. The term means storage that Anthropic runs. Workspaces on the **Anthropic managed** card in the Claude Console use it, and that card is the default for the Claude models that require 30-day data retention.